An agency's operations lead, Dana, wants all her web developers to open Claude Code on Sonnet 5, switch only among Sonnet 5.x and Haiku, and never land outside that set by choosing "Default". These managed settings cover all three goals:

```json
{
  "model": "claude-sonnet-5",
  "availableModels": ["claude-sonnet-5", "haiku"],
  "enforceAvailableModels": true,
  "env": {
    "ANTHROPIC_DEFAULT_SONNET_MODEL": "claude-sonnet-5"
  }
}
```

`model` starts each session on Sonnet 5. `availableModels`, the allowlist, limits the `/model` picker to Sonnet 5.x and Haiku. `enforceAvailableModels` makes the Default option resolve to a model on that allowlist, and the `env` variable pins what the `sonnet` alias resolves to. Dana shouldn't trim the file down to the first two keys: without `enforceAvailableModels` or the `env` block, a developer who selects Default gets the runtime default rather than the version pinned in `model`.